**Q: My plan was to give people access to Claude Enterprise first and sort out logging a few weeks in, once things settle. Any problem with that?**

Yes, reverse the order. Set up visibility before members get access. The stretch between first access and the day you turn recording on has no content record behind it, and questions about past activity can only be answered from records you were keeping at the time.

Visibility here means three things: the Compliance API, which records conversation content and audit log events; OpenTelemetry, which reports how the surfaces are running; and retention, which sets how long content is kept. The Compliance API is the content record, and your Primary Owner is the one who enables it, so schedule that step ahead of first access.